A DevOps engineer started tau2-bench, Sierra's benchmark for agentic tool use, in the background and is watching its log and its results file. Minutes pass, the log shows nothing, and the file holds an empty list.

Neither one reports progress, as the τ-bench setup guide for Anthropic's "Picking the Right Model" workshop warns. `tau2` buffers stdout, and it creates `results.json` up front with `"simulations": []`, filling it only once the run finishes. Tailing either one says nothing about how far the run has come.

For a background run, the guide's instruction, addressed to Claude when it performs the setup, is to wait for the process to exit, for example with this loop in a background task:

```bash
until ! pgrep -f "tau2 run" > /dev/null; do sleep 3; done
```

Once the loop ends, the captured output and `results.json` can be read.